**My Bedrock account has Opus under a different ID than the one my self-hosted Managed Agents server sends. Do I need to rewrite the agent definitions?**

No, leave the agents alone. They name models by Claude API ID, and the self-hosted Claude Managed Agents server translates that ID for the provider. When your cloud account uses a different one, add `model_id_overrides` under `inference` in the server's settings file, mapping the Claude API ID to your account's ID:

```yaml
inference:
  provider: bedrock
  region: us-east-1
  model_id_overrides:
    claude-opus-5-6: us.anthropic.claude-opus-5-6
```

The two IDs must name the same model. The server builds each request for the model that the agent names, so an override is not a way to substitute a different model.